`NewStreaming`, reached as `client.Messages.NewStreaming` in the Anthropic Go SDK, takes the same context and `anthropic.MessageNewParams` as `client.Messages.New`. Its only return value is a stream of Claude API events, so there is no `err` to test at the call itself.

```go
stream := client.Messages.NewStreaming(context.TODO(), params)
for stream.Next() {
	event := stream.Current()
	_ = event
}
if stream.Err() != nil {
	panic(stream.Err())
}
```

`Next()` advances, `Current()` reads the event, and `Err()` reports a failure after the loop has ended. The variable `params` stands for an `anthropic.MessageNewParams` value.